**Q: I'm new to this. Can Juno do things for me, or does it only chat?**

Juno, the Claude-based health assistant for people with chronic illness, can take actions. Its voice and text agents share roughly 50 tools for tasks like medication tracking and calendar management. You can tell Juno you have taken your morning medications and have it update the log, or ask it what you have missed. On a low-energy day, you can have it reshape your calendar around the most important tasks and push the rest to later in the week.